**Coverage fell the week a setting changed**

At an elevator maintenance company, a chart tracks what share of files uploaded to Claude Enterprise show a classification. It dropped sharply once technicians began chatting with code execution off, although they label their Word manuals as before.

The chart draws on `purview_sensitivity_labels`, the Compliance API field (in beta) for Microsoft Purview sensitivity labels. Some content reaches Claude only as text, and it then has no labels in file metadata, chat messages, or the Activity Feed. Word and PowerPoint files in a chat with code execution off are one example. Two others are Word and PowerPoint files in a project on claude.ai and text that arrives from Claude connectors. These are examples, so other text-only content can lack labels too.

The developer should move such content into an "unknown" series instead of counting it as unlabeled.